Reviewing a teammate's Python code, Daniel is puzzled. The function `book_team_meeting` on their MCP server only returns a sentence or two of text, yet running it in Claude Code ends with a reserved room.

The function is an MCP prompt, a saved message marked with `@mcp.prompt()` in the MCP Python SDK, and it books nothing itself. When someone picks it and types `2027-03-01`, the MCP server calls the function with that date, which returns:

```plaintext
Find an available room for eight people at 9:00 a.m. on 2027-03-01. If no room is available at 9:00, try 10:00, then 11:00. Book the first room you find, and tell me which room and time you booked.
```

Claude Code puts that text into the conversation as if the person had typed it. Claude then calls the server's tools, `find_available_rooms` and `book_room`, to carry out the request.